**How many people in a group were active?**

Suppose a Claude Enterprise administrator requests a week of activity grouped with `group_by[]=rbac_group_id`. A member who was active on five of those days is counted once, because the headcount for a date range is worked out exactly across the group's active members over the whole window rather than added up day by day. Without `group_by[]`, each row covers one user and the headcount is null. This value is `distinct_user_count`, returned by the Claude API's beta List User Activity endpoint (`GET /v1/organizations/analytics/users`), which takes an API key with the `read:analytics` scope.